Connectors, plugins, and extensions that a user added outside **Code** in Claude Desktop on third-party (3P) aren't loaded after that user switches to standard Claude Desktop, the claude.ai sign-in mode, as long as the migration to Claude Enterprise is off on the device. Of the MCP server entries that the administrator manages, only a built-in Microsoft 365 connector set in the device's managed profile is loaded by the standard mode. Those administrator entries are the ones under `managedMcpServers`.